Braces rather than brackets surround the audience when Python code asks the SPIRE Agent for a JWT-SVID (SPIFFE identity token), because `fetch_svid` expects a set of strings. The request goes through `JwtSource`, imported from `spiffe`, which uses the socket at `SPIFFE_ENDPOINT_SOCKET`. To authenticate to the Claude API, wrap the call in a function returning `svid.token` and give it to the Anthropic Python SDK's `WorkloadIdentityCredentials`:

```python
import os
import anthropic
from anthropic import WorkloadIdentityCredentials
from spiffe import JwtSource

AUDIENCE = "https://api.anthropic.com"
jwt_source = JwtSource()


def fetch_jwt_svid() -> str:
    svid = jwt_source.fetch_svid(audience={AUDIENCE})
    return svid.token


client = anthropic.Anthropic(
    credentials=WorkloadIdentityCredentials(
        identity_token_provider=fetch_jwt_svid,
        federation_rule_id=os.environ["ANTHROPIC_FEDERATION_RULE_ID"],
        organization_id=os.environ["ANTHROPIC_ORGANIZATION_ID"],
        service_account_id=os.environ["ANTHROPIC_SERVICE_ACCOUNT_ID"],
        workspace_id=os.environ.get("ANTHROPIC_WORKSPACE_ID"),
    ),
)
```